**Bringing notes that Cowork kept into Claude memory**

A person who wants the notes Cowork kept in Claude (third-party) carried over into their Claude memory can look in Claude Desktop under Settings > Import. The notes appear there when device management has enabled the import and a HIPAA restriction does not apply, and they can be added wherever memory import is offered. This addition to the import from Claude (third-party) came with version v4.4212.0 on 2026-10-29.